Suppose deployment runs through MCP tools, with one server each for dev, staging, and production, and every server exposes a `release` tool. One gate can cover all of them in Claude Code. The gate is a bash script, marked executable with `chmod +x`, and it is registered in `.claude/settings.json` as a `PreToolUse` command hook whose matcher accepts any server name:

```json
{"hooks": {"PreToolUse": [{
  "matcher": "^mcp__.*__release$",
  "hooks": [{ "type": "command",
    "command": "${CLAUDE_PROJECT_DIR}/.claude/hooks/release-gate.sh",
    "args": [],
    "onFailure": "block" }]
}]}}
```

Version 2.1.295 of Claude Code or newer is required for `onFailure`, and Windows users outside WSL will see all releases blocked because the script can't start there.